For a quarterly review, Mei-Ling compares which Claude products her colleagues create artifacts in. Her validation step expects a row for every product name and keeps flagging the Office one as missing.

The check is too strict. The organization analytics `/artifacts` endpoint reports just four `product` values: `chat`, `claude_code`, `cowork` and `chat_cowork_unified` (Chat and Cowork unified, meaning Cowork's features inside claude.ai chat). These four are the surfaces that create artifacts, and `office_agent` is not among them.

The full list of canonical Cost & Usage product names has five entries, and Get Connector Usage (`GET /v1/organizations/analytics/connectors`, Claude Enterprise plan, `read:analytics` scope) can return any of them, `office_agent` included. Mei-Ling should therefore keep a separate allowed list per endpoint, with four names for `/artifacts`. Rows carry `product` only when the request grouped by it with `group_by[]=product`.